**Q: What token counts does `BetaMessageDeltaUsage` report in the Claude Platform's beta Messages API, and which ones might come back empty?**

Its four token counts are all cumulative. `input_tokens` is the number of input tokens used, `cache_creation_input_tokens` is the number used to create the cache entry, and `cache_read_input_tokens` is the number read from the cache. Each of those three is either a number with a minimum of 0 or null. `output_tokens`, the cumulative number of output tokens used, is typed as a plain number.

Among its other fields, two nullable ones add detail. `iterations` (`BetaIterationsUsage`) is a per-iteration token usage breakdown in which each entry represents one sampling iteration. `server_tool_use` (`BetaServerToolUsage`) gives the number of server tool requests.